"First checks" in the fictional runner-infra triage example of Anthropic's oncall-kit is an ordered list of four steps. Step 1 scopes the problem by runner class. Step 2 is a provider stockout check, meaning whether the cloud provider has run out of a machine type. Step 3 builds a timeline of runner-image updates, pool-size changes and scheduler deploys in the window. Step 4 is reading one dead job's full log. The checks run in that order and stop when the timeline explains the symptom.